Since her team began using coding agents, Yuki, a tech lead at a game studio, has watched pull requests arrive faster than her senior engineers can read them. She tried Anthropic's automated reviewer in its early preview and wonders what has changed since.

Anthropic described the same problem when it made Code Review, the Claude Code feature that reviews pull requests, generally available on October 15, 2026. In its words, "Coding agents keep increasing the pace at which teams write code, and the review bottleneck hasn't eased." For general availability, Anthropic said it improved Code Review in three ways: it made it faster, better at finding the bugs that matter, and easier to tune to each repository. Yuki can use those three points, speed, bug finding and per-repository tuning, when she compares it with what she saw in the preview.